Organization settings > Artifacts is where an owner of a Claude organization with the HIPAA-ready configuration turns on Claude Docs, Slides, Design, Dashboards, and Motion. The owner must accept the terms first. Turning these artifact types on doesn't bring them under the organization's business associate agreement (BAA). All five remain outside it, so people using them must keep protected health information (PHI) out.